# Who decides on a paused tool call? A guide for Managed Agents in Rust

Claude Managed Agents (beta) can pause a tool call and wait for the application's approval, for instance when the agent's toolset uses the `auto` permission policy. A Rust program answers from the loop that streams the session's events over SSE (server-sent events). The deciding logic belongs to the developer, conventionally in a function named `approve`. Its companion, `run_custom_tool`, executes custom tools and is also the developer's code.

Both functions receive the same two things: the tool's name, and its input as a `serde_json::Value`. Run `cargo add serde_json` to get that type.

**A person is watching.** Have `approve` ask them, showing the name and input so they can judge the call.

```rust
fn approve(name: &str, input: &serde_json::Value) -> bool {
    println!("Allow {name} with {input}? [y/N]");
    let mut answer = String::new();
    std::io::stdin().read_line(&mut answer).is_ok() && answer.trim() == "y"
}
```

**The decision can be written down.** Instead of prompting, `approve` may apply a rule of the developer's own, using the name and input that it is handed.

**Nobody is watching the run.** Deny the paused calls.

One option is excluded in every situation: allowing each paused call without distinction. An `approve` that always returns `true` should never ship.

To view a run, open its trace at `https://platform.claude.com/workspaces/default/agents/sessions/{session_id}`. Replace `default` with the workspace ID when the API key is not in the Default workspace.